General App (OAuth) is the app type to select when creating a Zoom app for Team Chat. In the Zoom App Marketplace (marketplace.zoom.us), a developer clicks Develop → Build App and picks it there. The Zoom plugin's `build-zoom-team-chat-app` skill, in Anthropic's knowledge-work-plugins repository, warns against Server-to-Server (S2S) OAuth, stating that "S2S apps don't have the Chatbot/Team Chat feature. Only General App (OAuth) supports chatbots."